Retrofitting a cache onto finished code does not have to mean editing every request by hand. If an application already talks to the Claude API but has no prompt caching, its developer can give Claude Code this single prompt:

```text
/claude-api add prompt caching to this integration
```

The `/claude-api` prefix invokes the Claude API skill, which ships with Claude Code. When Anthropic ran it on the code behind its own caching measurements, the skill added explicit cache breakpoints.